**Q: What needs to be in place before the fakechat demo in Claude Code will work? I'm on my company's Team plan, if that matters.**

It matters. Fakechat is the localhost demo for channels, the research preview feature that pushes messages into a running Claude Code session, and it has these prerequisites:

- Claude Code installed and authenticated with a claude.ai account or a Claude Console API key.
- Bun installed, since the pre-built channel plugins are Bun scripts.
- In a Team, Enterprise, or managed Console organization, an admin must enable channels in managed settings.

The third item applies to you, so ask your admin first. To check for Bun, run:

```bash
bun --version
```

If that command fails, install Bun. Channels aren't available on Amazon Bedrock, Google Cloud's Agent Platform, or Microsoft Foundry.